**I've already uploaded a report and have its ID, `file_abc123`. How do I point Claude at it from Rust?**

Build a document block from the ID with `DocumentBlockParam::from_file_id()`. In the Anthropic Rust SDK (in beta), that constructor references an uploaded file as a document, and the block goes into a user message beside your question:

```rust
let question = MessageParam::user([
    DocumentBlockParam::from_file_id("file_abc123").into(),
    ContentBlockParam::text("What are the main findings?"),
]);
```

Pass `question` to `.messages([question])` on `MessageCreateParams::builder()` and send it as usual. An uploaded file is one of four possible origins: the SDK creates images and documents from bytes, a URL, base64 data, or an uploaded file.